# Should a slow PostToolUse hook run with `async: true`?

Claude Code runs `PostToolUse` hooks after a tool completes. For a command hook that takes a long time, the choice between waiting for it and running it in the background depends on how turns get interrupted and on what the hook returns.

**How interruptions treat a synchronous hook.** Queuing a message with `Enter` during a tool call leaves the turn intact, so the hook keeps its usual `timeout`. `Esc` cancels hooks on the spot; when they must run, use `Enter` or `Ctrl+Enter` to send the message. If `Ctrl+Enter` ends the turn while a tool is running and the tool finishes, the hooks get 10 seconds, although in some cases that key acts as `Esc` for them. A command hook still running at the end of those 10 seconds is killed regardless of its `timeout`.

**What `async: true` gains.** A longer command hook is allowed to finish past that window.

**What it gives up.**

- The hook can no longer block or rewrite the tool result.
- `classifierContext`, the note for the auto mode classifier available in v2.1.236 or later, is ignored. A background response arrives after Claude Code has recorded the tool result.

**Choosing.** Use `async: true` when the hook's work matters but it returns no block, rewrite or classifier note. Stay synchronous otherwise. A synchronous hook that sends `classifierContext` faces two more limits. All hooks responding to one call share 2,000 characters, with the rest truncated, and notes on some read-only tools, including `Read`, `Grep` and `Glob`, are discarded.